Making an agent available to a workflow is separate from making it a delegation target in Claude Managed Agents. With the Anthropic Terraform provider, delegation targets are listed at `subagents.enabled.predefined_agents` in the `multiagent_20261001` object of a beta `anthropic_beta_agent`. For workflows, a developer writes the identical shape under a different setting name, which gives `workflows.enabled.predefined_agents`. The fragment below offers a reporter agent to workflows:

```hcl
workflows = {
  enabled = {
    predefined_agents = [
      { agent = { id = anthropic_beta_agent.reporter.id, version = anthropic_beta_agent.reporter.version } }
    ]
  }
}
```